**The application's two jobs for risky steps under async tools**

Protecting a risky step in a Claude Platform agent with async tools (tools whose results can arrive well after their calls) comes down to two jobs for the application. The first is to reject the risky call until the application's own records show that the approval or check passed. The second is to take the step's values, such as a payee, address or URL, from those records and not straight from Claude's call.